`allowed_inference_geos` is an optional List of String inside the `data_residency` block of `anthropic_beta_workspace`, in the Anthropic Terraform provider. It holds the permitted inference geo values. If omitted, it defaults to 'unrestricted', which allows all geos. In Terraform, the API value "unrestricted" is written as a list with one element:

```terraform
data_residency = {
  allowed_inference_geos = ["unrestricted"]
}
```

Removing the argument from the configuration keeps the current value.